**Sending an agent's status notices somewhere else**

*Is there a way to catch the system notices my Claude Agent SDK agent produces and relay them to a chat tool? And what should my handler return?*

Use a `Notification` hook. It's a callback that receives system notifications from the agent, so you can forward them to external services such as Slack. No matcher is needed when you register it. Return an empty object, since `Notification` hooks don't modify agent behavior. In Python:

```python
from claude_agent_sdk import ClaudeAgentOptions, HookMatcher


async def notification_handler(input_data, tool_use_id, context):
    print(input_data.get("message", ""))  # forward it from here
    return {}


options = ClaudeAgentOptions(
    hooks={
        "Notification": [HookMatcher(hooks=[notification_handler])],
    },
)
```

SDK sessions run this hook only for some notification types: `permission_prompt` (TypeScript Agent SDK v0.3.233 or later, Python Agent SDK v0.2.139 or later), `elicitation_complete`, `elicitation_response` and `plugin_notification`.